**Propper plugin for Claude: which skills come with it?**

The skills listed for the Propper plugin in the Claude marketplace include these six:

- agreement-starter-pack, which installs ready-to-use agreement templates
- agreement-workflows, which supplies shared vocabulary for agreement work
- build-gen-template, which turns a repeatedly rewritten document into a reusable template
- compare-contract-versions, which reports what changed between two versions of the same agreement
- embed-signing-in-your-app, which helps build e-signature into an application
- extract-contract-dates, which turns an agreement's dates, deadlines and notice windows into a dated list

Propper is an e-signature plugin, and alongside these skills it includes a connector that connects to mcp.propper.ai.